**Ultracode and the effort level are independent in Claude Code v2.1.284 or later**

Ultracode, the Claude Code setting under which Claude orchestrates dynamic workflows, is separate from the effort level in v2.1.284 or later. Turning it on or off with `/effort` or the `ultracode` setting leaves the level unchanged, and picking a level in the `/effort` slider or `/model` picker leaves ultracode as it was. If `CLAUDE_CODE_EFFORT_LEVEL` or an effort cap sets the session's level, ultracode stays on at that level. The `--effort ultracode` flag is different, since it also sets `xhigh`.